**One of my agent's tools is a build job that takes around ten minutes. Will the Claude message thread still be there when I send the result back?**

Don't count on it. Message threads (Messages API beta, header `message-threads-2026-08-12`) are best-effort: a thread expires 5 minutes after its last request. Each response that the API stores restarts the 5 minutes, so a loop with quick turns keeps the thread alive, but a ten-minute gap exceeds the window.

The 1-hour figure is not extra time to continue: it says the API deletes the thread no more than 1 hour after its last use. When a continue request comes back as a 404 with `thread_not_found`, send the full conversation from your own copy in a new create request, with `system` and `tools`.